`UserPromptExpansion`, `Setup`, `SubagentStart`, `PostToolUseFailure`, `PostToolBatch`, `Stop`, `SubagentStop` and `Notification` have the same minimal `hookSpecificOutput` shape in the TypeScript Agent SDK. Apart from the required `hookEventName`, each accepts just an optional `additionalContext` string. `PermissionDenied` is equally small but differs: its one extra field is an optional boolean, `retry`.

```typescript
const subagent: SyncHookJSONOutput = {
  hookSpecificOutput: { hookEventName: "SubagentStart", additionalContext: "..." },
};
const denied: SyncHookJSONOutput = {
  hookSpecificOutput: { hookEventName: "PermissionDenied", retry: true },
};
```